**Q: My app has a toggle that switches the agent to read-only halfway through a chat. Should I swap `systemPrompt` when the user flips it? Using the Claude Agent SDK.**

Send the new instructions in the conversation instead. By default, Claude Code records the system prompt on a session's first request and reuses it until the session is compacted, so a changed `systemPrompt` wouldn't reach Claude on the next turn.

There are two ways to deliver the change. The first is to include the new instructions in the next user message you send. The second is a hook: return `additionalContext` from a `UserPromptSubmit` or `PostToolUse` hook callback, phrased as a factual statement such as "The workspace is now read-only". Either route also fits when the user edits the agent's configuration in your app.